The tokenizer that arrived with Claude Opus 4.7 is the current one, and it fits fewer words into each token than earlier Claude models did. On it, 1M tokens is roughly 555k words or 2.5M Unicode characters. Models before Claude Opus 4.7 fit about 750k words in 1M tokens. All of these figures are approximations, useful when estimating how much text a 1M-token context window can take.